**Login or federation rule? Second Terraform config, brand-new Anthropic workspace, Managed Agents resources going in.**

Either works with the beta Anthropic Terraform provider. The first option is a CLI login under a new profile, tied to the workspace:

```
ant auth login --profile <new name> --workspace-id <id>
```

The second is a Workload Identity Federation rule that your first configuration, the one creating the workspace, makes for that workspace. It carries an extra requirement: the same first configuration must add the rule's service account to the workspace with an `anthropic_workspace_service_account` resource.

A login fits work at a terminal, and a federation profile selected with `ANTHROPIC_PROFILE` is the choice for a pipeline. In both cases, set `workspace_id` in the second configuration's provider block so the provider stops if the credential acts elsewhere.